Raj, an engineering manager, must decide when a Model Context Protocol (MCP) standard for describing servers is mature enough to plan around. He assumes that a merged specification alone marks the finish line.

The MCP Server Card Working Group measures success more broadly, with four criteria. Spec changes must be accepted by Core Maintainers. SDK implementations must be available. Real-world clients with reach must implement the proposal, and real-world servers with reach must implement it as well. By the group's own standard, accepted spec text meets only the first of the four. Raj can use the same list as a checklist: acceptance, SDK support, adoption by clients with reach and adoption by servers with reach.